**Is `validate-store` just a config linter, or does it really touch my secret manager?**

It does real work. On a self-hosted Claude Managed Agents server, `validate-store` creates a test secret under the prefix that you reserved in the `secret_store` settings, reads it, and then deletes it. The server itself isn't started for the check. On a host, the command is:

```bash
./cma-server validate-store -config /etc/cma-server/config.yaml
```

You can recognize a passing run in two ways: the last line says `pass`, and the exit code is `0`. Run the command in the place where the server runs, with the server's environment, before the first start and again after any policy change.